The 3P updates guide in Anthropic's internal-comms skill (anthropics/skills) gives Claude a four-step workflow for a Progress, Plans, Problems report. Step one, clarify scope, confirms the team name and time period. Step two gathers information from available tools or directly from the user. Step three drafts the update following the strict formatting guidelines. Step four reviews the draft to ensure it is concise, taking 30–60 seconds to read, and data-driven.